**Prerequisites of the MCP Registry publishing quickstart**

The MCP Registry quickstart, which publishes a TypeScript Model Context Protocol (MCP) server with the `mcp-publisher` CLI tool, has three prerequisites:

- **Node.js**, since the server is written in TypeScript.
- **An npm account**, needed only for package-based servers.
- **A GitHub account**, because the quickstart uses GitHub-based authentication.

GitHub is one of multiple authentication methods that the MCP Registry supports. The Registry itself is currently in preview.